`upstream.allowed_ips` works by replacement, not by addition. In the Claude Enterprise MCP tunnel stack, this field names the IPv4 addresses or ranges that `mcp-proxy` can connect to. Left unset, it holds `10.0.0.0/8`, `172.16.0.0/12` and `192.168.0.0/16`. A list written by the operator stands in place of all three, so the sample below allows `172.16.0.0/12` and drops the other two defaults.

```yaml
upstream:
  allowed_ips:
    - 172.16.0.0/12
```